Whether a lawyer can quickly turn a model's output into a final answer is the main test in one legal company's ongoing model evaluations. Leading models are tried on real work, including legal drafting, contract analysis, structured explanations, and research questions, and the testing is continuous. The company running these evaluations is GC AI, whose platform serves in-house legal departments.